`--skip_bqsr` is an nf-core/sarek parameter that skips base quality recalibration, the step abbreviated BQSR. Its default is false. The sarek 3.7.1 reference in Anthropic's Bio-Research plugin mentions it in the troubleshooting entry for a BQSR failure: check that known sites are available for the genome, and for non-standard references skip the step by adding `--skip_bqsr`.